# Troubleshooting: Claude Code Does Not Follow a CLAUDE.md Edit

**Symptom.** You changed `CLAUDE.md`, the markdown file that holds your project instructions for Claude Code, in the middle of a session. Claude keeps working as though the old text were still in place.

**Cause.** Claude Code does not re-read the file from disk on each turn. It reads the `CLAUDE.md` files at and above the working directory at session start and hands them to Claude as a user message right after the system prompt, separate from the system prompt itself. Shortening is not the explanation, because the content is delivered without summarization or truncation.

**Fix.** Any one of these brings in the new version:

- Run `/compact`.
- Open the file through `/memory`.
- Start a new session, which is when the edit takes effect if you do neither of the above.

**Other ways to add rules mid-session.** Claude Code offers two built-in routes. The `/memory` command opens the file so you can edit it directly. Alternatively, ask Claude to "remember" a rule, and it appends that rule to the right `CLAUDE.md`:

```
Remember that we do not edit generated/.
```

**Billing side effect for Claude for Enterprise customers.** Claude Code applies Anthropic's prompt caching to `CLAUDE.md`. The opening request of a session pays the full input-token price for the file, and requests that follow within roughly five minutes of each other are billed at the much lower cache-read rate. The cache is content-addressed, meaning it is keyed to the file's content, so any change to `CLAUDE.md` invalidates it. Expect the next request to pay full price for the file again.